**Opted in, but the dietary rules didn't stick**

Yusuf, a home cook, told Claude last month about the religious dietary rules he follows. Yesterday he turned on Include sensitive topics in memory, then repeated the rules from an old tablet. Today Claude still doesn't know them.

Two rules of Claude's memory explain this. First, the setting only works going forward, so last month's conversation isn't saved retroactively. Second, each time Claude saves a sensitive topic it shows a notice above the message box for reviewing it or updating settings. On Claude for iOS or Android, that notice appears only in the latest version; on an older version there is no notice and the sensitive topic isn't saved.

Yusuf should update the app and state the rules again. If he declines the notice, or turns the setting off later, Claude removes any sensitive items already saved to memory.